`StopReason::Refusal` is the stop reason for a refused reply in the Claude API's Rust SDK, which is in beta. Because `message.stop_reason` is an `Option`, the pattern is written `Some(StopReason::Refusal)`. In that arm the program reads `message.stop_details` for the details, printed here with debug formatting. A refused reply should not be added back to the conversation with `add_message()`.

```rust
use anthropic::types::messages::StopReason;

match message.stop_reason {
    Some(StopReason::Refusal) => eprintln!("Refused: {:?}", message.stop_details),
    _ => println!("{}", message.text()),
}
```